Enable import is the Enterprise Admin Console setting that turns on the import wizard in Claude Desktop on 3P, the desktop app configured with a third-party inference provider. It sits under Capabilities > Claude.ai data import and is off by default. Organizations that deliver settings through an MDM profile or a bootstrap server set `enabled` to `true` under `claudeAiImport` instead. Users then open the wizard by going to Settings > Import & export and clicking "Import…". Importing Claude Enterprise history also needs "Allow members to export their own data" turned on in claude.ai.